**Document transcription with Claude's vision capability**

"How to transcribe documents with Claude" is a Claude Cookbook recipe published on March 3, 2024. It shows that Claude can read unstructured text and information inside images and PDFs using vision, then turn that content into structured text. The notebook uses the Anthropic Python SDK with the model `claude-opus-5-5`. Its worked examples send image files covering five cases: typed text, handwritten text, a form that mixes both, a question about a document page, and an org chart converted to JSON.